Nadia's study-helper chatbot answers perfectly on her machine, but a feature in the deployed version fails. She has reread the application logic twice and found nothing, because she never suspected a setting that only the live environment reads.

Automated debugging with Claude, a daily GitHub Action that gives Claude the production CloudWatch logs, suits this kind of bug. The Claude with Amazon Bedrock course shows it with a chatbot deployed to AWS Amplify. Claude discovered that production was using an invalid model identifier. The cause was a typo in a model ID that was referenced only in production configuration. Claude found the correct model ID format, updated the configuration file, and the fix was committed with a clear explanation of what went wrong and how it was resolved. With the same workflow, Nadia would get proposed fixes as a pull request to review.